A mobile game studio screens proposed player nicknames with Claude Haiku 5.5. The verdict is a single word, and the developer wants the model to answer without reasoning first. The request never asked for any reasoning, yet thinking is active.

On Claude Haiku 5.5, thinking is on by default, and adaptive thinking is the only thinking mode supported. It can be switched off with this request field:

```json
{"thinking": {"type": "disabled"}}
```

One condition applies: Claude Haiku 5.5 accepts the disabled setting only at effort `high` or below. The `effort` parameter on this model ranges from `low` through `max` and defaults to `medium`. Because `medium` is below `high`, the nickname screener can disable thinking without changing its effort. A request at `max` effort falls outside the range where disabling is accepted.